**Surely the queue hands over everything about the session?**

*A colleague says our launcher needs no extra API call, because whatever we claim from the environment's work queue is basically the session, file references and all. Is he right?*

He's mistaken, and it's a common way for file staging to fail in a Claude Managed Agents (beta) self-hosted sandbox. A claimed work item, the unit your worker takes from the queue, carries the session ID. It doesn't carry the session's `metadata` (`Metadata` in C# and Go), so an S3 path or commit SHA stored there won't be on the work item.

Your spawn script or `--on-work` handler needs one more request. Use the session ID to call `GET /v1/sessions/{session_id}`, then read `metadata` from the session that comes back.